Two upgrade checklists hang in a game studio's tracker, one for a C# asset-search agent and one for a Go build-runner agent. Both say "delete every type label that has just one choice," and the developer assigned to them suspects the rule is too broad.

That suspicion is right. The Claude SDKs for API version `2026-10-21` replace a one-value enum with a constant only when the field is required. An optional field keeps its enum. Two beta Managed Agents tool settings show the exception: `BetaManagedAgentsGlobToolConfigParams.Type` in C# SDK v13 and `BetaManagedAgentsBashToolConfigParams.Type` in Go SDK v2 are both optional, and both still use an enum. The checklists should ask first whether a field is required. One extra check applies in C#: two of the surviving enums have new names in v13, `Anthropic.Models.Beta.Agents.Type` and `Anthropic.Models.Beta.Environments.Type`.